A production planner compiles the daily numbers while one machine is still down. She worries the unfinished stoppage will show up as zero minutes, and that a safety concern raised on the floor will get lost along the way.

The breakdown-diagnosis skill in Anthropic's Claude for Manufacturing plugin emits a downtime record that addresses both worries. An ongoing outage carries a null duration rather than zero, and the `safety_flagged` field travels with the record.

The record follows the plugin's contract file, `shared/contracts/downtime-record.md`, in exactly the shape that the `daily-production-report` skill consumes, with no transformation between the two skills. The work is divided at the handoff: breakdown-diagnosis produces the record, while folding the diagnosis into the next production report's downtime log happens on the `daily-production-report` side.